No more than 21% versus consistently above 95% in aggregate: those are the two accuracy levels Anthropic's data team measured on its own evals of Claude answering analytics questions. Certain domains regularly reached around 99% in the better configuration. The team published the numbers on June 3, 2026 in "How Anthropic enables self-service data analytics with Claude." What separated the low figure from the high ones was the addition of skills, Claude Code's on-demand folders of markdown.